When an event takes place, where it is held, how it is rated and what it costs are the questions covered by schedules, venues, ratings, and pricing. Those four kinds of event detail are among what one Claude marketplace plugin for live entertainment provides, by its listing's own account. The plugin is called Fever Event Discovery.